`ProspectorCompany`, Common Room's object type for net-new companies, is recommended for territory planning and top-of-funnel list building. `Organization`, the type for accounts already in Common Room, is recommended for prioritizing warm accounts, expansion candidates and intent signals. These recommended uses come from the Prospector usage guide in the prospect skill of the Common Room plugin, a partner-built plugin in the GitHub repository anthropics/knowledge-work-plugins.